When you scaffold a Claude Code plugin with `claude plugin init` and give no author details, the name comes from `git config user.name` and the email from `git config user.email`. To supply different values, pass `--author <name>` and `--author-email <email>`. A description for the manifest goes in through `--description <text>`. If the target already holds a `.claude-plugin/` directory that you want replaced, add `--force` or its short form `-f`.

```bash
claude plugin init my-helper --author-email sam@example.com --force
```